An Owner of a marketing agency's Claude Team organization, Sofia, gets a message from a new operations manager: he was supposed to be an Admin but arrived with a basic User role. The agency assigns roles from groups in its Identity Provider (IdP).

This is group mapping, which Claude and Claude Console organizations can combine with just-in-time (JIT) provisioning or SCIM directory sync; Team plans have JIT only. A wrong role calls for two checks. First, Sofia verifies in the IdP that the manager is assigned to the correct group. Second, she verifies in the Organization and access settings that this group is mapped to the correct role. After any correction, the manager must log out and log back in, because the agency uses JIT. An organization on SCIM would instead click "Sync" or wait for the automatic sync cycle.